**Who runs what in a board game ranking service?**

Writing a handover note for a board game ranking site, a developer reaches the part where Claude Opus 5.5 scripts hundreds of rating lookups. He needs to state who operates the place where those scripts run and how long their leftovers remain.

The site uses Anthropic's programmatic tool calling, where Claude's code calls the site's tools. It is a managed version of sandboxed execution and requires the code execution tool, version `code_execution_20260120` or later. Anthropic handles three jobs: container management, code execution and secure tool call communication. The environment is an opinionated Python setup tuned for Claude.

For the second question, the feature is built on the code execution infrastructure and uses the same sandbox containers. Container data, including execution artifacts and outputs, is retained for up to 30 days, and the feature is not eligible for zero data retention.